**Which Modal workspaces Claude Science members can reach**

An organization can name the Modal cloud compute workspaces its members may connect to from the standalone Claude Science desktop app. An empty list does not block everything here: like null, it permits every workspace. Changes to this list reach the Compliance API feed (`GET /v1/compliance/activities`) as arrays of workspace names in `previous_value` and `current_value`. They are filed under the update type `claude_science_modal_workspace_allowlist_changed` in a `ClaudeOrganizationSettingsUpdated` activity.